Removing an IAM role looks like an emergency brake for a Managed Agents session, but on Claude Models on Google Cloud (Anthropic managed) it isn't one. Permissions mattered when the session was created and are not consulted again during the run. The session has to be told to stop, and it becomes eligible for archiving or deletion once it is `idle`. The event that does this, sent on its own, is `user.interrupt`.